`[VERIFY: rule — confirm against your prep course outline]` is a flag defined by the bar-prep-questions skill in the law-student plugin of Anthropic's claude-for-legal repository. It belongs in answer explanations for MBE (Multistate Bar Examination) questions. Whenever the rule explaining why the correct choice is correct is not one Claude is confident on, the skill tells Claude to attach the flag. The instruction covers every MBE explanation, and the skill says to use the flag liberally.